One Delete project request may not finish the job for a large project. In the Compliance API, deleting a project in claude.ai's new projects experience that has many sessions can take several calls. A 429, or a 503 with no error code, can arrive after some of the sessions have already been deleted, and those sessions stay deleted. Claude Enterprise organizations should export what they must keep before the first call.